**I've been through everything and still can't tell why my self-hosted runner never logs the auto mode check. What's left?**

Report an issue, and include the session's ID. That's the last step when a Claude Code self-hosted runner's log has no `auto mode server check` line and none of the checks explains it.

Before filing, make sure you covered them all: the session ran the command in auto mode on Claude Code v2.1.341 or later, your proxy or gateway doesn't reject model requests that ask for the server-side classifier review, any wrapper script keeps file descriptor 3 attached, and you searched for `[runner:warn]` lines containing `auto mode's server-side safety check` or `Claude Code started without`. The session's ID is in its claude.ai/code URL. Self-hosted environments are in public beta on Team and Enterprise plans.